An investigator named Farid suspects that money is leaving one account and returning to it through several others. Each transfer looks harmless alone, and he has been drawing the hops on paper to see the loop.

Similarity search doesn't capture this relationship signal, so the Claude Cookbook's fraud review agent on Claude Managed Agents has a separate custom tool, `detect_fraud_ring`. It takes an `account_id` and traces the sender-to-recipient chain for circular-flow, mule or layering patterns. The Python handler runs a MongoDB `$graphLookup` (graph traversal) pipeline with a default `max_depth` of 4:

```python
def tool_detect_fraud_ring(coll, account_id, *, max_depth=4) -> dict:
    pipeline = build_graph_pipeline(account_id, max_depth=max_depth, collection=coll.name)
    docs = list(coll.aggregate(pipeline))
    return _jsonable(summarize_ring(docs[0] if docs else {"chain": []}, seed_account=account_id))
```

The cookbook's `summarize_ring` helper condenses the chain into a ring summary with fields such as `network_size`, `circular_flow` and `suspicious_patterns`, and `_jsonable` makes it JSON-safe.